Infringement triage is one of the Claude for Legal contributing guide's examples of putting behavior into a skill's own `SKILL.md` instructions. The guide says that a design patent question should not pass the triage only because the shared guardrail "Scaffolding, not blinders" lets the model override the utility-patent workflow. Instead, the skill should branch on the D-prefix itself, the prefix that marks a design patent, and route the question to the ordinary-observer test.